**Deciding whether to fall back to `query()` after a failed claim**

When a claim on a spare Claude Code process goes wrong, the key question is whether the prompt ran. In the TypeScript Agent SDK (v0.3.282 or later, where `SpareProcess` from `prewarm()` is alpha), the rejection message of the `claimed` promise answers it. For every rejection except one, the prompt never ran, and the right step is starting the session through `query()`. The exception is a live session that lacks the requested `model` or `maxThinkingTokens`, identified by a message starting with `option_not_applied`.